A newly hired regulatory counsel at an energy company inherits a folder with a final rule published well over a year ago. Before anyone spends a week rewriting policies, she wants to know whether the rule still stands.

The policy-diff skill in Anthropic's claude-for-legal repository, part of its regulatory-legal plugin, puts this check first. Step 0 of its workflow tells Claude to confirm that a rule is actually in force before comparing it with policy. It lists three red flags:

- The applicability or compliance date has passed by more than 30 days, with no confirmation that it wasn't delayed.
- The rule is more than 12 months old.
- The rule is a politically contentious final rule, since major rulemakings are frequently challenged.

Her rule meets the second flag, so its status needs checking before the comparison proceeds.